Role IDs such as `rbac_role_016J8xVtKpDq3Wy9ZmN2hR4s` appear inside the group object when the Claude API's sample output lists a Claude Enterprise tenant's role-based access control groups. Even a lone ID is wrapped in an array, and the field containing that array is `role_ids`. The sample belongs to the beta List RBAC Groups endpoint, `GET /v1/organizations/rbac_groups`, available only to Claude Enterprise organizations. A shortened group object:

```json
{
  "id": "rbac_group_012rppKaSVsmTo6NqRDXQXNF",
  "role_ids": ["rbac_role_016J8xVtKpDq3Wy9ZmN2hR4s"]
}
```